`gcloud iam service-accounts describe` is the gcloud CLI command that reveals a Google service account's numeric unique ID, the value an Anthropic federation rule needs in `claims.sub` when a Google Cloud workload uses Workload Identity Federation (WIF) to reach the Claude API.

```bash
gcloud iam service-accounts describe inference-worker@my-project.iam.gserviceaccount.com --format='value(uniqueId)'
```

It prints a number such as `104892101234567890123`. Copy that number into the rule in its entirety; a shortened prefix of it is not the correct value.